**Code review: summarizing organization changes from the compliance activity feed**

The Python function below receives one parsed activity from the `data` array of the Claude API's `GET /v1/compliance/activities` response.

```python
LABELS = {"workspace": "workspace", "rbac_role": "role"}

def summarize(a):
    if a["type"] == "org_capability_grant_added":
        return f'{a["grant_type"]} added to {LABELS[a["principal_type"]]} {a["principal_id"]}'
    if a["type"] == "org_analytics_api_capability_updated":
        return "analytics on" if a["current_value"] else "analytics off"
    if a["type"] == "org_chat_cowork_unified_enabled":
        return "unified experience on"
```

**Removals are dropped.** A capability grant can be added to or removed from a workspace, a role, or a cloud account linked in the Verification Portal. `org_capability_grant_removed` carries the same `grant_type`, `principal_id` and `principal_type` fields as `org_capability_grant_added` and needs a branch.

**The label lookup will raise `KeyError`.** `principal_type`, the kind of principal holding the grant, can also be `aws_account`, `google_cloud_project` or `unspecified`, and values may be added over time. Use `LABELS.get(kind, kind)`. `principal_id` varies with the kind: a tagged ID for a workspace or role, an AWS account ID, or a Google Cloud project number.

**A null value is reported as "off".** `org_analytics_api_capability_updated` records the organization's `analytics_api` capability being enabled or disabled. Its `current_value` (the state immediately after the change) and `previous_value` (immediately before) are optional booleans that can be null. Read them with `.get()` and treat `None` as unknown:

```python
state = {True: "on", False: "off"}.get(a.get("current_value"), "unknown")
```

**Only half of the Chat and Cowork pair is handled.** The organization's setting for the unified Chat and Cowork experience produces `org_chat_cowork_unified_enabled` when turned on and `org_chat_cowork_unified_disabled` when turned off. Both have the same optional, nullable `previous_value` and `current_value` booleans.